An engineer maintaining a teaching assistant wants to know which of the math lookups have to wait for each other and which can run at the same moment.

The mathematics sequence of the `k12-lesson-plan-creation` skill (anthropics/k12-teacher-skills) has only two dependencies across its Learning Commons Knowledge Graph calls. One is the standard's identifier, `caseIdentifierUUID`. The other is the `lessonIdentifier` that `find_curriculum_lessons` returns and `find_materials_for_lesson` needs.

That produces three stages. First, Claude resolves the standard with `find_standard_statement` and `academicSubject="Mathematics"`. Next, it issues four calls as one parallel batch, each with its full parameters: `find_standards_progression_from_standard` for the prerequisite, `find_learning_components_from_standard`, `find_misconceptions_for_standard` and `find_curriculum_lessons`. Last, it fetches the materials with `find_materials_for_lesson`, once the `lessonIdentifier` is in hand.